**I'm new to administering Claude Code. How do I control which host gets the managed settings hash when we use our own gateway URL?**

Define the gateway address and the hint-header switch side by side, in one managed settings file or one MDM profile. A `managed-settings.json` would look like this:

```json
{
  "env": {
    "ANTHROPIC_BASE_URL": "https://llm-gateway.example.com",
    "CLAUDE_CODE_GATEWAY_HINT_HEADERS": "1"
  }
}
```

`ANTHROPIC_BASE_URL` names the host Claude Code sends its requests to, and `CLAUDE_CODE_GATEWAY_HINT_HEADERS` turns on the `x-claude-code-managed-settings-checksum` header for that custom URL. The header holds a `sha256:` hash of the managed settings the session loaded and requires Claude Code v2.1.327 or later. Treat the hash as sensitive, and don't use it as a security control.